Written instructions, added skills and tools connected with MCP (Model Context Protocol) are the ingredients for making an agent without writing any code, and the finished agent can then be shared with teammates. The service offering this is ClickHouse Cloud, an analytical database listed in the Claude Marketplace. Team sharing of such agents is governed by ClickHouse Cloud permissions.